**Q: With hundreds of tools on the Check server for Claude, does it include anything for finding and running them?**

Three of the tools in the Claude marketplace listing for Check, the US payroll infrastructure platform, are named for tools and toolsets themselves instead of payroll objects. They are `search_tools`, `list_toolsets` and `run_tool`, and they come first in the list, ahead of payroll tools such as `approve_payroll`. For context, the listing says that the server connects Claude to the Check Payroll API and offers over 270 tools across 18+ toolsets. It gives these three tools by name only, without parameters.